**Q: What does "That message didn't get through to Claude." mean? Saw it in a Slack thread right after a few of us mentioned Claude.**

It's about timing. In Claude Tag, this message means that requests arrived faster than Claude accepts them at that moment. Wait a few seconds, then mention Claude again. It belongs to the session start errors, which appear before any work begins, and it is one of the specific messages that Claude posts when it can name why a start failed, in place of the generic "Something went wrong starting a session. Try again in a moment." The pause and the new mention are the whole fix.